**Glossary: the vocabulary of extended thinking in the Claude Messages API**

**Extended thinking.** A legacy form of thinking for earlier Claude models that lack adaptive thinking. The developer chooses a token budget per request, and the model thinks against that budget ahead of its answer. The feature is deprecated, with adaptive thinking as the recommended alternative.

**`"enabled"`.** The `thinking` type that switches extended thinking on. It goes together with a budget, as in this Python argument:

```python
thinking={"type": "enabled", "budget_tokens": 4000}
```

Claude 4.7 and later models don't support it and reject the request with a 400 error.

**`budget_tokens`.** The amount of thinking to aim for. Its floor is 1,024, and it must stay below `max_tokens` so that the answer has space. A value near 1,024 is a reasonable first try for short tasks, and 16,000 or more suits complex ones. Treat both as starting points and revise them from results. On a supporting model such as Claude Opus 4.5, the number works as a target: the model can stop long before reaching it.

**`max_tokens`.** The only hard limit in the request. A budget of 4,000 is valid with `max_tokens` of 8,000 and invalid with `max_tokens` of 4,000, since the budget has to be strictly smaller.

**Assistant turn.** The unit at which extended thinking happens. Claude Opus 4.5 with a budget set thinks at the start of every assistant turn, whether the request is hard or trivial.

**`usage.output_tokens_details.thinking_tokens`.** The response field that reports how much thinking Claude used. Compare it with the budget when deciding whether to move the number up or down.